**Quick way to check that the OAuth credentials I gave Claude Code for an MCP server actually got configured?**

Run `claude mcp get <name>` with the name you chose when adding the server. For a server added as `my-server`:

```bash
claude mcp get my-server
```

Use this command to verify that OAuth credentials are configured for that MCP server. It's a useful check after adding an HTTP or SSE server with pre-configured credentials through `claude mcp add` or `claude mcp add-json`. Signing in is a separate step, which you do by running `/mcp` in Claude Code and following the browser login flow.